A data scientist has written a custom command that summarizes experiment logs, and it asks for a model family rather than an exact version. He runs Claude Code through Microsoft Foundry and wonders which Sonnet the command will use, given the Sonnet he picked for his session.

The command names the family with this line:

```
model: sonnet
```

Claude Code 2.1.354 changed how that line is resolved. On Amazon Bedrock, Google Cloud's Agent Platform and Microsoft Foundry, skills and commands with `model: opus`, `sonnet` or `haiku` use the session's version of that family. His command therefore follows the Sonnet version of the session it runs in. The same rule applies to a skill or command that names `opus` or `haiku` on those three providers.